**Got ``but no `web_search` tool was provided``. I only sent back my own tool's output. Why does search matter?**

The previous Claude Messages API response was mixed: it called your client tool and left a web search waiting on the server. The API runs that search during your follow-up, so it must still be defined. Repeat the same `tools` array; dropping the waiting tool produces this 400 `invalid_request_error`. Other server tools show different names in the message.

Two more fields apply in specific cases. When the waiting block is an `mcp_tool_use` block, send the same `mcp_servers` as before. When the response includes a `container`, as with the code execution tool, send its ID back in the follow-up request.